Behavioral conformance is a measure in Anthropic's "Zero Trust for AI Agents" guide that tracks whether agent actions align with intended policies and expected patterns. Teams establish behavioral baselines during controlled deployment and then measure drift over time. Key indicators include tool usage patterns, output characteristics, and decision distributions. The guide says an agent that suddenly favors different tools, or whose outputs change in character, warrants investigation even when no single action triggers an alert.